An architecture firm's agent has produced load calculations, and the developer has been asking it in chat to paste file contents back one at a time. That is slow, and it stops working once the agent is paused, since a paused agent refuses new work.

Self-hosted Claude Managed Agents lets you take files directly from a session's `/workspace`, by either of two routes. One is copying from the container or pod while it runs. The other is mounting the volume read-only. The volume is called `<project>-ws-<session-id>` on Docker Compose and `workspace-<sandbox-name>` on Kubernetes.

On both routes, pick a copy tool that doesn't follow symbolic links; `tar` is one. Afterward, make sure that the copy printed no error and that `tar -tf` lists the expected files, and unpack the archive in an empty folder.